**Does sending the `thinking-display-updates-2026-08-18` beta unlock progress updates for Claude Managed Agents too?**

It doesn't. Progress updates are the short notes Claude writes between tool calls, and the beta setting that shows them is `thinking.display` with the value `"updates"`. That setting lives inside the `thinking` field, which a Managed Agents agent definition doesn't have. With no `thinking` field, there's no `display` value for you to set.

The display setting is offered only on the Messages API. To show users what a Managed Agents agent is doing, follow its progress through session events instead. If your product depends on displaying Claude's progress updates as a status line, build that part on the Messages API.